**Visual token cost of an image for Claude**

Visual token cost measures how many tokens an image consumes on the Claude API. The formula is `⌈width / 28⌉ × ⌈height / 28⌉`, with each division rounded up. When the result exceeds the model's visual token budget, Claude resizes the image. In Python:

```python
import math


def count_image_tokens(width: int, height: int) -> int:
    """Visual tokens consumed by an image: one token for each 28x28 pixel patch."""
    return math.ceil(width / 28) * math.ceil(height / 28)
```